# Worked Example: Sharing a Claude Artifact Across Two Enterprise Organizations

Mara and Devin work for the same company, which runs two Claude Enterprise organizations under one parent organization. Mara wants Devin's comments on a doc artifact. In her organization, "Email invitations outside your organization" is off, but an Owner has turned on "Email invitations within your parent organization." That setting lets her invite him, through a feature that's in beta on Enterprise plans.

She opens the doc, clicks "Share," and types in the "Add people" field. Devin isn't suggested, so she enters his full work address, which is at a domain the company has verified. The Invite option reads "Within your parent organization"; an address at any other domain would have been refused. She selects it, chooses "Commenter" under "Their access," and clicks "Invite." Had Devin been in her own organization, typing his address would have added him directly.

Devin first opens the invitation while signed in to his personal account and gets an error, which in this situation is "This invitation isn't available" or "Page not found." He switches to his work organization, which sits under the same parent and uses his verified-domain address. Artifacts is turned on there, which he needs in order to comment, edit, or open a doc or sheet.

In every other way, Devin counts as someone invited from outside Mara's organization, including toward the limit of 50 people per artifact. At any access level he can duplicate most artifacts into his own organization, and removing his access later would leave that copy in place.